**What schedule should a Claude cache keep-alive run on, and can a late one revive an entry that already lapsed?**

Send the first keep-alive request within 4 minutes of the moment the previous request started, then repeat every 4 minutes. Stop when the next real turn arrives or the session ends. The clock begins at the request's start, not at the end of the response, because the 5-minute lifetime of Claude's default prompt cache is measured from there.

A late request can't rescue the entry. After expiry, whichever request comes next, a keep-alive or a normal turn, writes the prefix again at the cache write price rather than paying the lower read price.